**Screen-driving bot fails after a model upgrade**

Librarians at a regional consortium rely on a bot that looks at screenshots and types catalog records into an old terminal program. It ran on Claude Fable 5.1 through the Claude API. After the developer changed the model ID to `claude-fable-5-2`, every request came back as a 400 `invalid_request_error`.

The cause is the version of computer use that the bot declares. Claude Fable 5.1 takes either form: the `computer_toolset_20260801` toolset, or the earlier `computer_20251124` tool with the `computer-use-2025-11-24` beta header. Claude Fable 5.2 and Claude Mythos 5.2 support computer use through the toolset, and both reject a declared `computer_20251124` tool on every platform but Amazon Bedrock.

The fix is to migrate the bot to `computer_toolset_20260801`. Because Claude Fable 5.1 accepts the toolset too, the developer can migrate first and switch models afterward.